**Q: The token-counting endpoint rejects my Claude API request ever since I added tool search. How do I measure input size now?**

The token-counting endpoint rejects server tools, and tool search falls into that group, so it cannot size this request. Send the request to the model instead with `max_tokens: 1`, then read the billed input from the response's usage figures. The meters are `input_tokens`, `cache_creation_input_tokens`, `cache_read_input_tokens` and `output_tokens`, and the first three describe the input side. This workaround is a real model call: it is tiny, but it is paid. If an agent or script is doing the measuring on someone's behalf, get the same approval that you would for any other spend. The approach applies to requests with other server tools too.